**The Disable operator-only tokenless authentication setting**

**Disable operator-only tokenless authentication** is the Claude Console setting that stops your operator service account from billing Linked billing customers without their own access tokens. It appears under the operator service account on the app's **Client authentication** tab. Turn it on, then confirm in the dialog box. In the API, the setting is named `disable_operator_only_auth`. The change is reversible: switching the same setting off brings back the default, operator-only authentication. Linked billing is offered through Claude Platform OAuth, a Beta Service.